**Where to start creating or linking an internal organization for EFS**

*First time doing this. We serve Claude to customers and want Enterprise Frontier Safeguards for our staff's org too. Which org do I pick, and where do I click?*

Start from the customer side. In the Verification Portal (portal.anthropic.com), select the organization that carries your customers' traffic, not the staff one. Under **Programs**, find the **Enterprise Frontier Safeguards** card and follow its setup steps to create or link your internal organization. The link is permanent.

After that, set up Enterprise Frontier Safeguards (EFS, in beta) in a new workspace in the internal organization. If the portal says it copies zero data retention (ZDR) to an organization you create, wait until Legacy ZDR is on there first.